The Intuit QuickBooks plugin is installed from the Plugins page in Claude:

1. Go to Plugins at claude.ai/plugins.
2. Search for "QuickBooks."
3. Select "Intuit QuickBooks," then click "Add."
4. Click "Finish setup" if it appears.
5. Click "Try in chat."

The plugin is available in the United States for all Claude plans on web and desktop. On Team and Enterprise plans, an Owner or Primary Owner needs to add the plugin and connector first.